A developer of a code-review assistant finds objects that Anthropic wrote to her company's own bucket, tries to open one, and cannot read it. She wonders whether the write was corrupted.

If the objects are Sealed Safety Data, being unreadable is expected. In Enterprise Frontier Safeguards (EFS), a beta offering, Sealed Safety Data consists of prompts, responses, and model reasoning, encrypted in Anthropic's format. EFS requires customer-owned storage for it, meaning a bucket in the customer's own cloud account. Owning the bucket does not make the content readable: the customer's team can't read Sealed Safety Data, which exists for automated safety monitoring.

To read what the code-review assistant was asked and what it answered, she should look to a different category, the Transcript, which is a readable copy of a prompt and response.